A language tutor who had tried building AI tools gave up three times: once because the tool demanded programming, once because it handled her language unevenly, and once because changing services wiped out her work. Anthropic's case study on ChatAndBuild, a no-code app development platform, described these same three barriers as the state of AI development before Claude. First, traditional platforms required extensive coding knowledge, which limited AI creation to technical specialists. Second, non-English speakers faced inconsistent language support. Third, users who invested time building AI expertise lost everything when switching platforms, "trapped in a rental economy with no ownership of their digital intelligence." ChatAndBuild, built on the Claude Platform, lets people create AI applications in natural language without coding experience.